`ANTHROPIC_BASE_URL` points a self-hosted Claude Managed Agents server at a model gateway, a service that you run to receive the server's model calls, while `inference.provider` stays at its default of `anthropic`. This setup fits a gateway that accepts the same requests as the Claude API and uses one long-lived credential. Set the variable to the gateway's address. Then put the credential that the gateway expects in either `ANTHROPIC_API_KEY` or `ANTHROPIC_AUTH_TOKEN`.